**Why does my Claude agent seem to have no idea what its actions actually did?**

*I built my first agent with Claude. It calls tools fine, but it acts like it's working in the dark. Is there a name for what I'm missing?*

The missing piece is called environment inspection. It means giving Claude a way to observe the environment around it, so that it understands the results of the actions it takes. Without that ability, Claude operates blindly: it issues an action and has no view of what followed. This is why environment inspection is crucial for building effective AI agents. In practice it can take the form of a screenshot returned after a click, or reading a file's contents before changing them.